**Briefing: new items and pricing notes on Claude's pricing page**

Anthropic's pricing page for Claude marks two entries in its plan tables as new, and it attaches notes to its model prices that affect how those prices are read.

**Monthly API credits (new).** Three plans carry them. Max includes $100/month, Ultra includes $200/month, and Team includes up to $500/month. Free and Pro have none, and neither do the self-serve and sales-assisted Enterprise plans. These credits are a separate row from usage credits.

**Claude Duet (new).** Pro, Max, Ultra and Team include it. On both Enterprise plans it is in private beta, and the Free plan does not have it. A footnote adds a condition: whether Claude Duet is available depends on the customer's billing country.

Taken together, Max, Ultra and Team are the plans that list both new items outright. Pro lists Claude Duet without the API credits.

**US-only inference.** For workloads that need to run in the US, Anthropic makes US-only inference available at 1.1x pricing. The multiplier covers both input tokens and output tokens.

**Prompt caching.** The caching prices that the page displays reflect a 5-minute TTL (time to live). Extended prompt caching is explained separately, so the displayed figures should be read as the 5-minute case.